The organization-wide `order_by=updated_at` walk of List chats is the way to keep a set of custodians (named users) current by update time in the Claude Enterprise Compliance API. Run it without `user_ids[]` and select the custodians' chats from its results. The alternative of combining `user_ids[]` with any `updated_at.*` bound is deprecated, with a 400 error for such requests after September 22, 2026. For exports ordered by `created_at`, continue to use the user-filtered listing.